**Q: Why does openshell-policy prove a new sandbox's policy twice, and what happens if either proof fails?**

The two proofs examine different things. In the openshell-policy reference (anthropics/claude-quickstarts), the boundary for both is the base rules plus the ceiling, the signed limit on a kind of agent's network access. Before creation, `prepare` proves base plus the starting grants inside that boundary. If it fails, no sandbox is made and the Managed Agents session waits on its first tool call. Just after creation, `verify-sandbox` proves the policy that the OpenShell gateway reports for the sandbox, which a gateway-wide policy or a provider could have added to. A failure there means no worker runs and the sandbox is stopped, since another one would come out the same.